Letting guests or anonymous users into a Zoom App takes two pieces, according to the `zoom-apps-sdk` skill in the Zoom plugin for Claude. One is the `promptAuthorize` flow, which belongs to In-Client OAuth, Zoom Apps authorization done without a browser redirect. The other, which the skill lists first in its reading order for this use case, is Guest Mode with its three authorization states.